A comic-lettering app offers artists a "scrap this attempt" action. The developer wants nothing left of a scrapped attempt: no entry in the list, no conversation log and no leftover working environment.

Deleting the session in Claude Managed Agents (beta) covers all three. It removes the session's record, its events and its associated sandbox, and the removal is permanent. The Python SDK call is:

```python
client.beta.sessions.delete(session.id)
```

Artists often scrap an attempt while the agent is still at work, and a `running` session cannot be deleted. In that case the app sends a `user.interrupt` event by itself, waits until the status is `idle`, and deletes afterward. An open workflow run might still cause a 400 error. Files that the session produced are erased with it, so any page worth keeping must be downloaded first.